The Browser Toolset Quickstart in anthropics/claude-quickstarts contains three pairs of files, each with a Python and a TypeScript version. `run.py` / `run.ts` is the place to start: it builds the example driver, hands it to the tool runner and prints the model's messages. `exercise.py` / `exercise.ts` drives the same toolset with no model involved. `cdp_browser.py` / `cdp-browser.ts` is the example driver itself, a subclass of the SDK's abstract browser toolset that controls one Chromium tab over raw Chrome DevTools Protocol (CDP).